**I found an example called "Send Your First Message" in the Zoom plugin for Claude. Who do those messages come from when they get sent?**

They are sent as the authenticated user. That example belongs to the team-chat skill of the Zoom plugin, a partner-built Claude plugin kept in the GitHub repository anthropics/knowledge-work-plugins under `partner-built/zoom-plugin`. Its full heading is "Send Your First Message (Team Chat API)", and it opens by saying that it is for Zoom's Team Chat API, where messages go out as the user who is authenticated. The plugin as a whole helps with planning, building and debugging Zoom integrations, and this example covers the endpoint, a minimal payload and common pitfalls for sending a Team Chat message.